Registering his own encryption key went smoothly, so the engineer behind a hiking-trail guide app marked the task done. The next morning, linking that key to a workspace failed. He went looking for a test button he might have skipped.

With customer-managed encryption keys (CMEK) on Claude Platform on AWS, there is no separate validation step. Keys, which must be AWS KMS keys, are registered and attached in the Claude Console or through the external key endpoints, which are authorized through IAM actions. Validation is implicit: the attach call performs an encrypt/decrypt round with the key. A key policy problem therefore surfaces at attach time and stays hidden at registration.

He should check that the key policy grants access to the `aws-external-anthropic.amazonaws.com` service principal, and that the key is single-region and in the workspace's AWS account and region. Then he attaches it again.